`claude_code.managed_settings_resolved` is a Claude Code OpenTelemetry event, requiring v2.1.274 or later, that is logged with the managed settings a session resolved. It fires once when the session starts, again if the managed settings or the policy helper's state changes mid-session, and when Claude Code refuses to start or ends the session for one of the reasons listed by the `error.type` attribute. One exception applies: Claude Code doesn't export the refusal event from an interactive session in a folder you haven't trusted.